**The `anthropicAws` upstream provider**

`anthropicAws` is the Claude apps gateway provider for Claude Platform on AWS, which serves the first-party Anthropic API on AWS infrastructure. It requires Claude Code v2.1.198 or later, and earlier gateway releases reject it at boot. This `gateway.yaml` upstream authenticates with an API key read from an environment variable:

```yaml
upstreams:
  - provider: anthropicAws
    region: us-east-1
    workspace_id: wrkspc_...
    auth:
      api_key: ${ANTHROPIC_AWS_API_KEY}   # sent as x-api-key
```